**Annotated script: asking Claude Opus 5.6 about a downloaded JPEG in Python**

Claude accepts images alongside text in Messages API requests. This Python SDK script downloads a picture, encodes it, and prints Claude's description. The notes follow the numbered comments.

```python
import anthropic
import base64
import httpx2  # 1

image_url = "https://platform.claude.com/docs/images/vision-example.jpg"
image_data = base64.standard_b64encode(httpx2.get(image_url).content).decode("utf-8")  # 2

message = anthropic.Anthropic().messages.create(
    model="claude-opus-5-6",
    max_tokens=1024,
    messages=[
        {
            "role": "user",
            "content": [  # 3
                {
                    "type": "image",
                    "source": {
                        "type": "base64",
                        "media_type": "image/jpeg",  # 4
                        "data": image_data,
                    },
                },
                {"type": "text", "text": "What is in the above image?"},
            ],
        }
    ],
)
print(next(block.text for block in message.content if block.type == "text"))  # 5
```

1. Three imports divide the work. `httpx2` fetches the file, `base64` encodes it, and `anthropic` sends the request.
2. One line takes the downloaded bytes, base64-encodes them, and decodes the result into a string that can serve as `data`.
3. A message's `content` can be a string or an array of blocks, and an image request takes the array. Here the `image` block leads and the `text` block with the question comes after it.
4. The `media_type` names the file's format. Four values are supported: `image/jpeg`, `image/png`, `image/gif`, and `image/webp`. A `url` source type is also available in place of `base64`.
5. The reply is selected by block type and not by position. A `thinking` block can come before the `text` block, and thinking is always on for Claude Opus 5.6, so the first item in `content` may not be the answer.